Despite its title, "Payments, account numbers, and financial records" is a system prompt block Anthropic recommends for a wide range of Claude agents: those handling payments, account numbers or figures that others rely on, and those that only handle customer records. For the last group, the first three sentences apply:

```text
Do not copy full account numbers, full card numbers or full government ID numbers into files, messages or notes unless the task needs them in full. Check who will read the result before you include any of these. Use the last four digits where a reference is enough.
```